A schema draft at a car rental company has one rule for the browser: every conversation with Claude in Chrome goes in the "ran on the laptop" table. The developer wants to confirm the rule before writing the importer.

It holds only in part. In the Compliance API for Claude Enterprise organizations, Claude in Chrome's classic side panel and scheduled shortcuts run on the user's machine and produce local sessions. They come from `/v1/compliance/apps/sessions/local` with the `product_surface` value `claude_in_chrome`, and this coverage is in beta.

A Claude in Chrome conversation can also be a remote session or a chat. An importer that aims to catch all of them therefore reads the remote session endpoints at `/v1/compliance/apps/sessions/remote` and the chat endpoints too. The same Compliance Access Key and `read:compliance_user_data` scope work for all three.